Reviewing a pull request for a concert-ticketing bot on `claude-opus-5-6`, a lead engineer finds a patch for silent replies after seat lookups. She wants clear rules to judge it by.

The silent replies are empty Claude Messages API responses with `stop_reason: "end_turn"`, and Anthropic gives three best practices for them:

1. Never add text blocks immediately after tool results. It sets a pattern of user input after every tool use, and Claude follows it by ending its turn.
2. Don't retry an empty response without modification; sending it back won't help.
3. Use a continuation prompt only as a last resort, in a new user message such as `{"role": "user", "content": "Please continue"}`.

One exception limits the third rule. If the bot uses async tools and a call, such as a slow seat hold, is still running, it skips the continuation prompt and follows the async tools procedure for empty responses.